**Q: My team had one shared project in the Claude for Government web app that we all added files to. After we switch to Claude Desktop, will we still all see the same project?**

You won't. In Claude Desktop connected to Claude for Government, conversations, projects, and files are stored on each user's own device. Because a project lives on one person's machine, projects aren't shared between people.

In practice, a project that you build in Claude Desktop is on your device, and a colleague has their own separate projects on theirs. One thing administrators can still distribute to a group is skills: they can give everyone in the tenant, or in one organization, the same skills by adding them as a plugin in the Claude for Government admin portal.